A customized /pipeline-review skill in Claude Cowork holds your usage thresholds, your risk rules and your summary format. The skill originally comes from the Sales plugin and scores account health. Sharing the customized version with teammates lets every CSM (customer success manager) score health the same way, so red, yellow and green mean the same thing across the whole book of accounts.